Tomás, a data engineer on a Linux workstation, has wired Claude Code to several MCP servers and added hooks of his own. He turned on shell command sandboxing, then learned that those servers and hooks still ran unrestricted on his machine. His laptop has no Docker, and he would like to keep it that way.

The sandbox runtime is the place to start. The `@anthropic-ai/sandbox-runtime` package wraps the whole Claude Code process, so file tools, MCP servers, and hooks fall inside the boundary along with shell commands. It works on the host operating system without a container, needs no Docker, and takes low setup effort. On Linux and WSL2 it relies on `bubblewrap`, `socat`, and `ripgrep`. The runtime is a beta research preview, and its configuration format may change as the package evolves.